**How to review, grant, and remove Claude's access to a personal Microsoft account**

These steps cover Claude's Microsoft 365 connector with a personal account (for example Outlook.com, Hotmail, Live, or MSN) on a Free, Pro, Max, or Ultra plan. Team and Enterprise plans don't show the personal account option.

1. **Know the governing terms.** On Free, Pro, Max, and Ultra plans, Anthropic's Consumer Terms of Service and Privacy Policy cover this connection.

2. **Choose the personal account option.** Signing in with a personal account under the work or school option produces an authentication error.

3. **Check the permissions you are consenting to.** You consent for your own account, with no admin step. The connector asks for twelve Microsoft Graph permissions:

```text
User.Read
offline_access
Mail.Read
Mail.ReadWrite
Mail.Send
MailboxSettings.Read
MailboxSettings.ReadWrite
Calendars.Read
Calendars.ReadWrite
Files.Read.All
Files.ReadWrite.All
People.Read
```

4. **Expect two more requests at sign-in.** The sign-in also asks for `openid` and `email`. As a result, Claude learns the email address of the account you connect.

5. **Disconnect in Claude when you are finished.** Open Customize > Connectors and disconnect the Microsoft 365 connector there.

6. **Remove the permission on Microsoft's side if you want to.** Your Microsoft account also lets you remove the permission you granted. This is a second action, done in Microsoft's settings rather than in Claude.